**Should I submit the practice plugin I built while learning?**

*I finished the quickstart's `expense-reports` plugin and it validates. I figured I'd submit it to Anthropic's directory just to finish the process.*

Don't submit it. The `expense-reports` plugin is a small demonstration of the plugin format, written for a fictional finance product. Anthropic's directory is meant for plugins that other people will use, and it refuses a name that another organization has already listed.

Follow the same steps to build a plugin of your own, with its own name, skills, and connector. Make the manifest's `name` specific to your product, use lowercase words joined by hyphens, and never change it after release, since people install and refer to the plugin by that name.